**The Set up endpoint dialog box for Inference hooks**

**Set up endpoint** is the claude.ai dialog box where a Claude Enterprise organization tells Inference hooks where to send verdict requests. Click **Configure** on the Inference hooks settings page to open it, type the AI security server's address into **Endpoint URL**, and click **Next** to save. Only `https://` URLs are accepted. Before that save happens, prompts aren't inspected, and **Enforce verdicts** remains off and carries a **Requires endpoint** badge.